**Claude Approvals policy file: seat, set and classifier counts**

Claude Approvals caps several counts in a policy file (`.claude/approvals.yml`) and refuses a file that goes over. `seats` is the key that says how many people have to approve, written as a number or as sets with a `count`.

| What | Limit |
| :- | :- |
| `seats` as a number, or a set's `count` | 16 |
| Sets in one `seats` | 8 |
| Sets under `resolution` | 16 |
| Teams in one list, or in all the sets of one `seats` | 10 |
| Names under one `use` | 8 |
| Custom classifiers that a file names | 16 |
| Different classifier runs that a file asks for | 32 |